**Following a custom connector install link**

A custom connector install link opens the **Add custom connector** dialog on claude.ai with an MCP server's name and URL already filled in, along with a notice that the values came from an external link. Nothing is added until the user reviews the values and confirms. A signed-out user is prompted to sign in first and then sees the prefilled dialog. The link only prefills the form: it doesn't bypass the user's review, and it grants the server no permissions that the user hasn't confirmed.